**Worked example: checking on a deploy, then canceling it**

A team runs deploys through a custom tool in a Claude Managed Agents session with async tools, a beta feature that uses the `managed-agents-2026-04-01` header. A custom tool is answered by the team's own client code. One deploy call, made from one of the agent's scripts, has been running for 10 minutes.

The user asks how far the deploy got. The tool can't report partial progress through the call, since a call carries a single result. The client knows the state of its own work, so it sends a `user.message` with the update: three of five hosts are done. The primary thread reads this message. It would be the reader even if a subagent had made the deploy call.

Next the user cancels. The client handles this in two steps:

1. It stops the deploy in its own code.
2. It sends a `user.custom_tool_result` event with `is_error` set to `true`. The field is `isError` in Java and PHP, and `IsError` in C# and Go. The text reads: "I stopped this deploy at the user's request. Three of five hosts were updated." That covers both required points: the call was stopped, and the outcome is known.

The script that requested the deploy receives the error, while the agent's other scripts keep running. Had the call still been waiting for confirmation, the client would have denied it and sent no result.

The agent might call the deploy tool again after the cancellation, so the team built the tool to be safe when repeated.